**Claude Cowork activity into Splunk or Datadog: possible?**

Yes. Claude Cowork supports OpenTelemetry, which lets admins export usage and tool activity to Datadog, Splunk or whatever backend the organization runs, so the export is not limited to those two products. Anthropic's guide "Deploying Claude across your organization" raises this capability while discussing the security review that it recommends completing before a pilot. In that review, a security team will want to understand the auditability options alongside the data boundaries and the connector permission model, since Claude Cowork reads local files and connects to enterprise systems.